On a network with restricted outbound traffic, single sign-on for a self-hosted Claude Managed Agents server needs two hosts allowed, because signing keys are fetched from both. One is named by `jwks_uri` in the OpenID Connect issuer's discovery document. The other is the issuer's own host, which you set in the required `issuer_url` field of its `auth.issuers` entry. Copy that value from the `iss` claim of the issuer's tokens, since the two must match exactly.